EFS Transcripts treat tool activity and tool setup differently on Claude Platform. These Enterprise Frontier Safeguards (EFS) records, readable copies of prompts and responses, show tool calls and the results of those calls. They omit the platform's tool definitions and MCP server definitions, where the platform is the business serving the customer with Claude. Omission doesn't make tool definitions safe for secrets, because a customer who holds the bucket and sends requests might infer them.